**Telling apart 400 responses when stopping work**

An HTTP 400 from `POST /v1/environments/{environment_id}/work/{work_id}/stop`, the Claude API's beta Stop Work endpoint, does not identify the cause by status alone, since both of the endpoint's listed error codes share that status. The distinguishing value is in the response body at `error.details.error_code`. There, in addition to the general HTTP errors that every method may produce, a caller can find either `organization_on_hold` or `claude_code_key_creator_not_member`.